Asking for too much usage in a single page of the Claude API's legacy cost report makes the call fail with HTTP 400. Smaller pages solve it: the caller lowers `limit` on `GET /v1/organizations/cost_report` so that fewer daily buckets are requested, then fetches the remainder by passing each `next_page` cursor as `page`. Code can detect this case by reading `error.details.error_code` in the response body, where the value is `report_page_too_large`.